**Three fields on `session.thread_created`**

`session.thread_created` is emitted on the session stream whenever a Claude Managed Agents (beta) multiagent session creates a thread, the context-isolated event stream in which an agent works. Its highlighted fields are:

- `session_thread_id`, which identifies the new thread.
- `agent_name`, which names the agent behind it.
- `workflow_run_id`, which holds the run's id when the thread belongs to a dynamic workflow run and is `null` for any other thread.

A thread that the coordinator opens by ordinary delegation, outside any workflow run, thus arrives with `workflow_run_id` set to `null`.